**Payload minimality in SEP-3415**

Payload minimality is a recommendation in SEP-3415, the Model Context Protocol (MCP) Events extension proposal created 2026-10-05. Servers SHOULD put only enough in an event payload to identify and triage the event, leaving out the full content. An email event, for instance, carries the sender, the subject and a message ID without the full body. When the client needs the rest, it fetches it with tools. Small payloads reduce PII exposure in logs, queues and buffers, and they limit the surface available for injection.